**Porting a Claude tool runner script from Python to TypeScript. The Python version loops over the runner. How do I read results on the TypeScript side?**

In Anthropic's Python SDK, `client.beta.messages.tool_runner(...)` returns a runner that you can iterate:

```python
for message in runner:
    print(message)
```

In the TypeScript SDK, you can await the call to get the final message. Its `content` holds blocks, so check each block's type and print the text ones:

```typescript
const finalMessage = await client.beta.messages.toolRunner({
  model: "claude-opus-5-6",
  max_tokens: 1024,
  tools: [calculateSumTool],
  messages: [{ role: "user", content: "What's 15 + 27?" }]
});

for (const block of finalMessage.content) {
  if (block.type === "text") {
    console.log(block.text);
  }
}
```

`calculateSumTool` stands for a tool defined with `betaTool()` or `betaZodTool()`. The tool runner is in beta in both SDKs.